"Fix the System" is one of four strategies described in the Parameter Fixation Strategy reference of Anthropic's bio-research plugin. The scientist holds the organism, tissue or cell type constant and lets the question and tool change. According to the reference, this suits someone who is an expert in that system, and it enables asking multiple questions and trying various tools. Its example reads: "I study *Drosophila* neural development; I'll let the specific questions and methods emerge".